**Giving Claude Tag broad network access**

A Slack channel whose work needs many hosts can be opened broadly instead of host by host. Claude Tag does this through an environment that is organization-scoped and has its network access level at Full access. An admin pins that environment on the page of the channel, of its workspace, or on the **Slack** page, and afterward checks a previously failing fetch in a new thread. On each of those pages, the control is on the **Advanced** tab and is named **Environment**.